The meeting-booked component is one part of the Zapier for Sales plugin on the Claude marketplace. It acts on new bookings from Calendly, Chili Piper or SavvyCal, working through Zapier. Its listing gives four actions: creating or updating the deal in the CRM (customer relationship management system), assigning an owner, alerting Slack, and prepping the sales rep with account context.